**Case study: a backlog of sessions and a two-session trial**

A support agent built on Claude Managed Agents had accumulated 90 sessions and a memory store full of duplicates. Its developer wanted to run a dream, the research preview job that reads a memory store plus session transcripts and writes a new, tidied store. All 90 sessions would fit in one dream, since the maximum is 100.

Billing argued for a slower start. Dreams are charged at standard API token rates for the chosen model, and the cost scales roughly linearly with how many sessions go in and how long they run. With transcripts of similar length, a 90-session dream costs many times what a two-session dream does, and the developer had not yet seen any output. The recommended order is to try a small batch, confirm the curation quality, and scale up afterward.

The team preferred Sonnet or Haiku, which left five supported options: Claude Sonnet 5.6, 5.5, 5 or 4.6, and Claude Haiku 5.5, the only Haiku model available for dreams. The trial used the Python SDK:

```python
dream = client.beta.dreams.create(
    inputs=[
        {"type": "memory_store", "memory_store_id": store_id},
        {"type": "sessions", "session_ids": [session_a, session_b]},
    ],
    model="claude-sonnet-5-6",
    instructions="Merge duplicate notes about refund procedures.",
)
```

This dream was billed at Claude Sonnet 5.6 rates. Once it reached `completed`, the developer reviewed the output store in the Claude Console. The input store was unmodified, so an unsatisfactory result could be deleted and the trial repeated with different instructions before any larger batch was submitted.